**Q: How big is Spotify, according to Anthropic's write-up about it as a Claude customer?**

Anthropic's case study on Spotify's use of the Claude Agent SDK calls Spotify the world's most popular audio streaming subscription service. It puts the audience at more than 713 million users across 180+ markets. For the catalog, it lists access to over 100 million tracks, 7 million podcast titles and 350,000 audiobooks. These figures describe Spotify at the time of the case study, which lists the company as a large software business and centers on the background coding agent that Spotify added to its infrastructure in July 2025.